**Q: Will eval-audit-and-sweep let me pick my favorite models for the sweep, or how does it build the list?**

It builds the list from your API access. For the model-access check, the eval-audit-and-sweep skill in Anthropic's cwc-workshops repository tells Claude to default to all three model families pre-selected. Claude is to phrase the question as "deselect any model you don't have API access to" rather than "which do you want." The sweep grid, meaning the set of configurations the eval runs under, is then the full cross-product of every model you can call and all applicable parameter dimensions. The skill explicitly tells Claude not to invite you to trim that grid.